**Q: There's a group mappings setting in our Claude Enterprise org that we've never used. Should I turn it on to move people to custom roles?**

Don't. Claude Enterprise has two migration paths, and the right one depends on what you already use:

- **Group mappings**, which assign roles based on identity provider groups, are only for organizations that already enabled them for role assignment.
- **The bulk assignment tool** in Organization settings > Members is for every other organization.

Since you haven't enabled group mappings, leave them off while setting up role-based access control (RBAC). Turning them on without first assigning all members to mapped groups can cause members to lose access to your organization. Use the bulk assignment tool to change selected members' role to "Custom" instead.